**Q: My plan is to inject each customer's own field names into the structured outputs schema at call time. Will that hurt speed on the Claude API?**

It will. Each new or changed schema pays a wait while it compiles, so generating schemas per request means paying that wait repeatedly instead of once. Caching offers limited help, because a compiled schema stays cached only for a while after its last use. Define a fixed schema and reuse it; your application can map generic fields to each customer's names afterward, which needs no model call. Keep the tool set stable too, for the same reason. Also avoid changing the format in the middle of a conversation, since that invalidates the prompt cache on top of the compile wait.